Elevator technicians ask a troubleshooting assistant questions from shafts with poor signal. A streamed answer cuts off, the app resends the same request, and Claude's Messages API returns a 400 with `error_code` `thread_already_continued`.

The app relies on message threads (beta, header `message-threads-2026-08-12` on every request), where a continue request sends only the new messages and points to the previous response:

```json
"thread": {"type": "continue", "previous_message_id": "<previous response id>"}
```

A thread is append-only, and each `id` can be continued once. This error means the `id` has already been used. If the app holds the latest response, it continues from that response's `id`. Here the stream dropped before `message_stop`, so the app never received the response. It replays instead, sending its own copy of the full conversation with `system`, `tools` and `"thread": {"type": "create"}`.